A yes/no confirmation or a text-only choice can reach a TypeScript Claude Agent SDK app with no mockup, although the app enabled previews. That is expected: mockups go only on clarifying-question options where a visual comparison is useful, for instance a choice of layout or color scheme. An app should test for `undefined` before it renders anything. The value to test is the `preview` field of each `AskUserQuestion` option, which `toolConfig.askUserQuestion.previewFormat` enables but does not guarantee.

```typescript
if (opt.preview !== undefined) {
  // show the mockup next to opt.label
}
```